**Q: What is Claude for Financial Advisors, and where does it run?**

Claude for Financial Advisors is a plugin from Anthropic, published in the GitHub repository anthropics/claude-for-financial-advisors. It gives financial advisors a set of ready-to-run workflows for Claude Cowork. Those workflows draw live data from the tools the advisor's firm already uses, reaching them through third-party connectors, which link Claude to outside systems. The advisor skills and the connectors come bundled in a single install. The repository's README gives these installation commands:

```
claude plugin marketplace add anthropics/claude-for-financial-advisors
claude plugin install claude-for-financial-advisors
```